**Can't find `cf/` or `cf-worker/` in the Managed Agents self-hosted sandboxes quickstart. Deleted?**

They were renamed. When the Claude Managed Agents self-hosted sandboxes examples moved from anthropics/claude-cookbooks to anthropics/claude-quickstarts, two directories got new names: `cf/` became `cloudflare-containers/`, and `cf-worker/` became `cloudflare-worker/`.

Three provider directories kept the names they had before: `daytona/`, `modal/` and `vercel/`. The quickstart also added two directories, `docker-memory/` and `archil/`. All of them sit under `managed-agents/self-hosted-sandboxes` in claude-quickstarts, so any notes or scripts that point to `cf/` or `cf-worker/` need the new names.